**If I make `dmPolicy` stricter in the iMessage plugin, I'll lock myself out too, right?**

No. In the iMessage plugin for Claude Code, self-chat (texting yourself from your own Apple ID) bypasses `dmPolicy` whatever value it holds, including `disabled`.

The `dmPolicy` key in `~/.claude/channels/imessage/access.json` governs other people: it sets how texts from senders who are not listed in `allowFrom` are handled. Its default is `"allowlist"`, because the plugin reads your personal Messages database, `chat.db`. Under that default, texts from unlisted senders are dropped silently.

```jsonc
"dmPolicy": "allowlist",
```

The other values are `pairing` and `disabled`. With `pairing`, every contact who texts the Mac receives a pairing code, so use it only if very few people have the number.